Approval of a company and an organization's ability to accept the terms are separate matters for Enterprise Frontier Safeguards, a beta program from Anthropic. A company that uses Claude in a vendor's product may hold the approval while one of its organizations is unable to accept those terms. **Contact support** is what to click in that situation, which the application's page in the Verification Portal announces with the words **Setup isn't open for this organization yet**.